Halfway through a shift, Beatriz inherits a ticket that a colleague sorted with Claude. She has to tell quickly which parts are facts about the case, which part is meant for the customer and which is meant for her.

The output template of the ticket-triage skill, in Anthropic's customer-support plugin (anthropics/knowledge-work-plugins), separates these into three sections.

Key Details lists the customer, the impact, the workaround status (Available, Not available or Unknown), related tickets if found, and whether it is a known issue.

Suggested Initial Response is a draft first reply to the customer. It acknowledges the issue, sets expectations and provides a workaround if one is available.

Internal Notes are for the agent picking up the ticket. They hold any additional context, reproduction hints if the problem is a bug, and escalation triggers to watch for. Beatriz would read those notes herself and work from the draft when replying.